Sunita is polishing a signup page for her yoga studio and has three fixes in mind: add a pricing section, tighten the spacing around one button, and line up two photos. She has been typing every change into the chat box.

Claude Design offers three ways to refine a design, each suited to a different kind of change. Chat is best for broad or structural changes, new sections, or anything that needs explanation or context, so the pricing section belongs there. Inline comments, made by clicking a specific part of the canvas, suit targeted component-level changes such as the button's spacing. If a comment isn't picked up, which happens intermittently, she pastes it into the chat instead. Direct editing on the canvas lets her drag, resize and align elements for quick visual and aesthetic changes, which handles the photos.